**Q: My product gives each customer their own agent with their own logins. I'm planning a separate vault for every end user. Does that match what the Claude Managed Agents docs show?**

It does. Vaults in Claude Managed Agents are used for per-end-user credentials, and the Vaults docs page presents exactly this pattern: one vault per end user, with `external_user_id` stored in metadata. The page illustrates it with a made-up example, "Alice's Slack digest." This summary comes from the launch-your-agent example bank, collected 2026-06-14. For a hands-on treatment, the bank lists the CMA_operate_in_production tutorial, which teaches vaults for per-end-user credentials along with MCP toolsets, webhooks and resource lifecycle.